An operations manager at a consulting company switched on a rule that every Claude project must carry a charge code. A week later, dozens of older projects still have no code, and he assumes the rule is broken.

The rule is the "Required" toggle on a project tag, part of the project tags beta on Claude Enterprise plans. It works as designed: a required tag applies only to new projects created on the web. Projects that already existed aren't affected, so they keep going without a value, and their spend shows as "No tag value" in the report. To cover them, someone with "Can edit" access opens each project, clicks "Add tag" under Tags, selects the tag and picks or enters a value. Spend counts toward the tag only after it takes effect, about two hours later.